**Recovering a deployment after an unrecoverable run failure**

Recovery takes two actions from you: repair what caused the failure, then unpause the deployment yourself, because Terraform won't resume it. The situation arises when a Claude Managed Agents deployment has a run that no retry can rescue, for example one whose vault or environment has been deleted or archived, and the API pauses it. To diagnose it through the Anthropic Terraform provider, check two attributes of the `anthropic_beta_deployment`: the read-only `status`, which reads `paused`, and `paused_reason`.